A public library system posts a note in each branch's staff channel when a librarian's Claude course record changes. The script remembers when it last ran, yet it has no way of asking only for what is new.

The Admin API can list Claude Academy enrollments from a chosen time onward. Set `order_by=updated_at`, then give `updated_at[gte]` or `updated_at[gt]` a time that includes a time zone:

```http
GET /v1/organizations/academy/enrollments?order_by=updated_at&updated_at[gte]=2026-10-08T18:04:10Z
```

The filters depend on that ordering, so leaving `order_by` at its default of `created_at` isn't an option.

Expect a little overlap. Both filters can also return enrollments that last changed slightly before the time given. To avoid posting the same note twice, the script can store each enrollment's `id` and `updated_at` and skip the pairs that it has already handled.